**Registering an encryption key as a Claude User**

*I've got `roles/claude.user` on our project for Claude Models on Google Cloud (Anthropic managed). Can I register or update our organization's encryption key with that?*

No. Encryption key registrations are managed through five permissions, and `roles/claude.admin` is the only predefined role that contains them:

- `externalKeys.create`: `POST /v1/organizations/external_keys`
- `externalKeys.list`: `GET /v1/organizations/external_keys`
- `externalKeys.get`, `externalKeys.update`, `externalKeys.delete`: `GET`, `POST` and `DELETE` on `/v1/organizations/external_keys/{external_key_id}`

The read-only `get` and `list` are Admin-only too, so neither User nor Viewer can look up existing registrations. User and Viewer cover workspace resources, whereas `externalKeys.*` is checked on your Anthropic organization.